Some rows in an emergency-plumbing dispatch tool's spend export show plenty of tokens and a price of exactly nothing. The developer suspects a bug in his join, and the averaged rate he computed for that Claude model looks too low.

The join may be fine. In the Usage and Cost Analytics API, the token cost of rows for the `priority` service tier reads zero. Counting those tokens against a zero amount pulls a derived rate down, so the rows should be dropped.

To make them visible, he adds `group_by[]=service_tier` beside `group_by[]=model` on both `GET /v1/organizations/analytics/cost` and `GET /v1/organizations/analytics/usage`. He then removes the `priority` rows from both result sets and divides the remaining cost amounts, in cents, by their matching token counts. For per-model rates taken directly from Anthropic, the current Pricing page is the place to look.